An analyst at a logistics firm is assembling a weekly Zoom overview. Her wish list covers phone figures, a log of operations, remote help sessions, events already held and events still to come. She needs a permission for each panel.

The Reports table in `granular-scopes.md`, part of the partner-built Zoom plugin for Claude, gives each of these endpoints its own granular OAuth scope, meaning a permission string:

| Endpoint | Scope stem |
|---|---|
| Get telephone reports | `report:read:telephone` |
| Get operation logs report | `report:read:operation_logs` |
| Get remote support report | `report:read:remote_support` |
| Get history meeting and webinar list | `report:read:list_history_meetings` |
| Get upcoming events reports | `report:read:upcoming_meetings_webinars` |

All five are listed with `:admin` or `:master` appended, such as `report:read:remote_support:master`. The last two are easy to mistype: the history list's scope names only meetings, and the upcoming events scope says `upcoming_meetings_webinars`.